**My logs show `session.outcome_evaluation_ended` several times with the same session ID. Duplicate deliveries?**

Repeats can be separate, legitimate events. In Claude Managed Agents, where webhooks are in beta, `session.outcome_evaluation_ended` is scoped to one iteration: it signals that outcome evaluation for a single iteration has completed. A session whose work is evaluated over three iterations therefore has three such completions to report.

Write the handler with that scope in mind, and avoid logic that discards every later event of this type for a session or that reads the first one as the end of all evaluation. The payload holds only the event `type` and `id`, so follow it with a `GET` call to see where the session stands.